The server toggle in Claude Code's `/mcp` panel disables an MCP (Model Context Protocol) server without removing it. With a server toggled off, Claude Code stops connecting to it, keeps its configuration, and still lists it in `/mcp`, marked as disabled. Claude Code records the choice per project in `~/.claude.json`, in one of two lists: `disabledMcpServers` or `enabledMcpServers`.